Reviewing a draft memo, a junior associate sees an effective date for a privacy rule and wonders whether a drafting tool ought to warn her that the date may have changed.

In the privacy-legal plugin of Anthropic's claude-for-legal repository, it should. The plugin's Privacy Currency Watch file, a list of privacy areas most likely to have moved since model training, says that when a skill cites a privacy rule, effective date or threshold, it should note: "Privacy law is moving — this may have changed since my training. Verify at [source]. See `references/currency-watch.md`." The bracket stands for a named place to check. The note gives the associate the reason for caution, somewhere to verify the point, and the path of the file that tracks these areas.